**Grading an outcome and capping revisions in Managed Agents on Amazon Bedrock**

Asking an agent to work toward a graded outcome does not work on Amazon Bedrock: outcomes are unsupported there, and the request comes back with a 400 error. The beta List Events endpoint for Bedrock sessions still defines the stored form of the event involved. That form carries grading instructions as either a file rubric or a text rubric in `rubric`, plus a cap on evaluate-then-revise cycles in `max_iterations` (null if the input event gave no cap). The event type is `user.define_outcome`, represented by the object `BetaManagedAgentsBedrockUserDefineOutcomeEvent`.